The verdict "no changes recommended" counts as success in a Claude API preserved-thinking audit, and the report should say it plainly. Two conditions support it: the captured slice of conversations replayed thinking on most turns, and nothing was dropped. Preserved thinking, on models including Sonnet 5.5+ and Claude Mythos 5.2, accepts a thinking block only when the system prompt, tools and earlier messages match those that produced it. Integrations that change nothing already sent, even indirectly, never notice the check.